Sergei's travel-booking server speaks the Model Context Protocol (MCP). Midway through a booking tool call it asks the traveler to pick a seat, and whenever someone steps away to think it over, the whole call fails with a timeout.

The seat question is a nested request: a server request sent inside a client request. SEP-2260, an MCP proposal created 2026-02-16 with Final status, points out that nesting extends the parent request's duration to include the user's response time. Implementers MUST ensure that transport timeouts, such as the HTTP request timeout, are sufficient for these human-in-the-loop delays, and the delays may be unbounded. Sergei sized his timeout for machine work alone, so he has to reconsider it with a slow human answer in mind. SEP-2260 preserves the design as accepted; the current MCP specification states the authoritative requirements.